**Q: My cleanup script calls `claude project purge`. I read that the command was renamed, so the script is broken now, isn't it?**

The script isn't broken by the rename. Claude Code 2.1.288 renamed `claude project purge` to `claude purge`, but the old name still works and prints a notice. The current form is:

```bash
claude purge
```

Separately, 2.1.288 changed `/autocompact` to save the auto-compact window per model. Each model now keeps its own setting when you switch, so a window that you save for one model stays with that model.